**Supported key types and vault network rules for CMEK on Azure**

Key type and network rules are two properties of an Azure Key Vault setup that can fail verification for Anthropic's customer-managed encryption keys (CMEK). A key of an unsupported type fails, and so does an AES key shorter than 256 bits. In either case, create a key of a supported type and add that new key in place of the rejected one. Separately, the vault's network rules may block Anthropic, so compare them with the vault settings Anthropic needs.